The print farm agent at a 3D printing shop skips tool requests it cannot act on, such as a misspelled tool name or a call in a reply that ran out of room. Claude is never told what happened to them.

Anthropic's orchestration mode example for the Claude API (Python SDK, `claude-opus-5-6`) replies to every `tool_use` block, run or not:

```python
tool_results.append(
    {
        "type": "tool_result",
        "tool_use_id": block.id,
        "content": output,
        "is_error": is_error,
    }
)
```

If `stop_reason` is `max_tokens`, no call in that response is executed, and each gets "cut off at max_tokens, so not run". A name other than `Workflow` or `bash` gets `unknown tool: <name>`. Both set `is_error` to `True`. After the loop over blocks, the whole list is sent as one user message: `{"role": "user", "content": tool_results}`.